**Q: When does a clinical trial officially count as finished? I'm going by the protocol template in Anthropic's clinical-trial-protocol skill.**

The NIH/FDA clinical trial protocol template bundled with the clinical-trial-protocol skill, in Anthropic's anthropics/healthcare GitHub repository, answers this in Section 4.4, End of Study Definition. Its instruction reads: "A clinical trial is considered completed when participants are no longer being examined or the last participant's last study visit has occurred." Completion is therefore tied to what happens to participants: either examinations have stopped, or the final participant has had their final visit. The template is a suggested format for Phase 2 and 3 NIH-funded trials run under an FDA Investigational New Drug (IND) or Investigational Device Exemption (IDE) application.